# Life of a Zoom Meeting SDK app on Linux, stage by stage

This timeline draws on the Meeting SDK Linux reference in the partner-built Zoom plugin for Claude (anthropics/knowledge-work-plugins on GitHub).

**Stage 1: initialization settings.** The InitParam structure, `tagInitParam`, carries `strWebDomain` ("https://zoom.us"), `strBrandingName`, `strSupportUrl` and `emLanguageID` (for example `LANGUAGE_English`). Diagnostics are governed by `enableGenerateDump` for crash dumps, `enableLogByDefault` for logging and `uiLogFileSize`, the log file size in MB, which defaults to 5. The remaining fields are `rawdataOpts`, `obConfigOpts` and `wrapperType`.

**Stage 2: authentication.** On `IAuthService`, `SetEvent(IAuthServiceEvent*)` registers the auth callback and `SDKAuth(AuthContext&)` authenticates with a JWT; these and `LogOut()` return `SDKError`. The app can read state with `GetAuthResult()` (`AuthResult`), `GetSDKIdentity()` (`const zchar_t*`), `GetAccountInfo()` (`IAccountInfo*`) and `GetLoginStatus()` (`LOGINSTATUS`).

**Stage 3: raw recording.** `m_pMeetingService->GetMeetingRecordingController()` supplies an `IMeetingRecordingController`. If its `CanStartRawRecording()` returns `SDKERR_SUCCESS`, the app calls `StartRawRecording()` and then subscribes to raw data. Any other result means host, co-host or recording permission is still needed.

**Stage 4: cleanup.** The video and audio helpers unsubscribe first. Each existing service is then destroyed and its pointer cleared, and `CleanUPSDK()` comes last.

```cpp
void CleanSDK() {
    if (videoHelper) videoHelper->unSubscribe();
    if (audioHelper) audioHelper->unSubscribe();
    
    if (m_pAuthService) {
        DestroyAuthService(m_pAuthService);
        m_pAuthService = NULL;
    }
    if (m_pSettingService) {
        DestroySettingService(m_pSettingService);
        m_pSettingService = NULL;
    }
    if (m_pMeetingService) {
        DestroyMeetingService(m_pMeetingService);
        m_pMeetingService = NULL;
    }
    
    CleanUPSDK();
}
```